**Decision guide: does an async-tools program need the beta Messages call?**

Async tools are the Claude Messages API feature in which a slow tool call gets an immediate `tool_result` with `status: "running"` and a final result later, while a declared wait tool lets Claude pause until news arrives. Which `create` call to use depends on what else the request contains.

**Async tools and no beta feature.** Stay with the ordinary call, which is `client.messages.create` in Python. Async tools require no beta header and no beta call.

**Async tools plus a beta feature.** Server-side `fallbacks` is one such feature. Call `client.beta.messages.create` and send the beta header that belongs to that feature.

The second path costs little in the Python and TypeScript SDKs. Their beta types include both the `status` field and the wait tool, so the edits are limited to the `create` call and the type names.

For Python, the import moves from `anthropic.types` to `anthropic.types.beta`:

| Regular Python type | Beta Python type |
| --- | --- |
| `ToolUnionParam` | `BetaToolUnionParam` |
| `MessageParam` | `BetaMessageParam` |
| `ToolResultBlockParam` | `BetaToolResultBlockParam` |
| `ContentBlock` | `BetaContentBlock` |

For TypeScript, the replacements live under `Anthropic.Beta`. The tools array holds `Anthropic.Beta.BetaToolUnion`, the conversation holds `Anthropic.Beta.BetaMessageParam`, tool results are `Anthropic.Beta.BetaToolResultBlockParam`, and response content is `Anthropic.Beta.BetaContentBlock`. The logic that starts slow work, holds a wait call and delivers late results is left as it was.